An administrator keeps a spreadsheet of which model handled each delegated task in her team's Python agent. She fills it from the model that was asked for, and she suspects that some rows are wrong.

The requested model is not reliable for this. In the Claude Agent SDK for Python, the built-in `Agent` tool accepts a `model` input such as `"opus"` or `"haiku"`, but the subagent can start on a different model when `availableModels` or another override applies. The tool's output with `status` set to `"completed"` carries `resolvedModel`, which names the model the subagent started on. She should log that value from `UserMessage.tool_use_result`. The field requires Claude Code v2.1.174 or later.

```python
def starting_model(result: dict):
    if result["status"] == "completed":
        return result.get("resolvedModel")
```